# Worked Example: Counting MCP Clients in Visual Studio Code

**Problem.** A developer uses Visual Studio Code with two Model Context Protocol (MCP) servers: first the Sentry MCP server, then the local filesystem server. How many MCP clients exist, and what creates them?

**Step 1: Identify the host.** In MCP, the host is the AI application that coordinates and manages one or multiple MCP clients. Visual Studio Code plays that role here. Claude Code and Claude Desktop are other examples of hosts.

**Step 2: Apply the rule.** MCP has a client-server architecture. A host reaches its servers by creating one MCP client per server, and every client holds a dedicated connection to the server it corresponds to. A client is the component that maintains that connection and obtains context from the server for the host to use.

**Step 3: Follow the first connection.** When Visual Studio Code connects to the Sentry MCP server, its runtime instantiates an MCP client object that maintains the connection. The count is one.

**Step 4: Follow the second connection.** Connecting to the filesystem server causes the runtime to instantiate an additional MCP client object for this new connection. The count is two.

**Answer.** One host manages two clients, and the Visual Studio Code runtime created both.

**The view from the servers.** A dedicated connection per client does not limit every server to one client. A local server on the STDIO transport typically serves a single MCP client, while a remote server on the Streamable HTTP transport typically serves many. Both statements describe the typical case.